Claude 1 was a group of Anthropic models whose deprecation was announced on September 4, 2024. The deprecation announcement and the retirement were separate events on the Claude Platform. Retirement came about two months afterward, on November 6, 2024, when Anthropic retired the Claude 1 models together with the Instant models.